**Locating a plugin next to a TypeScript script**

*My plugin lives in `plugins/my-plugin` beside my TypeScript file. How do I point the Claude Agent SDK at it based on where the script is, regardless of the working directory?*

Build the path from `import.meta.url` and convert it with `fileURLToPath`, imported from `node:url`:

```typescript
import { query } from "@anthropic-ai/claude-agent-sdk";
import { fileURLToPath } from "node:url";

const pluginPath = fileURLToPath(new URL("./plugins/my-plugin", import.meta.url));

for await (const message of query({
  prompt: "What custom commands do you have available?",
  options: {
    plugins: [{ type: "local", path: pluginPath }]
  }
})) {
  if (message.type === "assistant") {
    console.log(message.message.content);
  }
}
```

A plain relative string such as `"./plugins/my-plugin"` is resolved against the SDK's `cwd` option, whereas this version is anchored to the script file. The path should end at the plugin's root directory.